**Member-added connectors in Claude for Government**

**Member-added connectors** appears on the **Connectors** card under Integrations on the Claude for Government **Config** page. It controls which other connectors members can use in Claude Code, beyond web search and the connectors that administrators add. The choices are **None** (the default), **Only these** with an **Allowed connectors** list, and **Any connector**. It applies to Claude Code and to Claude Desktop 2.2553.0 or later; earlier Claude Desktop versions ignore it. The setting takes effect once the agency has the **Claude Code** section on the Config page, which during Claude Code's early access appears when the agency has access.